Building a prospect list in Claude means narrowing both the companies and the people inside them, and the Lusha plugin offers criteria for each. On the company side, the filters are industry, headcount, revenue, technographics, funding and intent. On the person side, the search uses title, seniority, department and location. Lusha's Claude marketplace page files this under "Lead generation and prospect lists."